# Per-client and per-request controls in the Anthropic Rust SDK

The Anthropic Rust SDK (in beta) is the async Rust library for the Claude API. Its behavior is adjusted in two places: the client builder, whose settings cover every request, and methods chained onto one call before `.await`.

Timeouts can be set in both places. A request that nobody configures times out after 10 minutes. Calling `timeout()` on the builder moves that default for the whole client, and calling it on a request changes only that request:

```rust
// Every request from this client:
let client = ClientBuilder::from_env()
    .timeout(Duration::from_mins(1))
    .build()?;
// This request only:
let message = client
    .messages()
    .create(params)
    .timeout(Duration::from_secs(20))
    .await?;
```

Response metadata is a per-call choice. A plain `create()` yields the message, while a call with `with_response()` attached yields the status, the headers and the body together:

```rust
let response = client.messages().create(params).with_response().await?;
println!("{} {:?}", response.status(), response.headers());
println!("{}", response.into_body().text());
```

Middleware, which is your own code wrapped around each request, is registered on the builder. You write it as an async closure that receives the request and a `next` handle, and `next.run(request)` passes the request along:

```rust
let log = middleware::from_fn(async |request, next| {
    let response = next.run(request).await?;
    println!("{}", response.status());
    Ok(response)
});
let client = ClientBuilder::from_env().middleware(log).build()?;
```

The last two examples both print a status, but they suit different needs. A developer who wants the headers of one particular call adds `with_response()` there. One who wants something done around all requests writes it once as middleware.